**Why writing `not_available` can count as a marketplace change**

Suppose a plugin marketplace in a Claude Enterprise organization reports `not_available` as its default and you write `not_available` to it through the Plugins API. If no default was ever set, that request counts as a change, because the reported value stood in for a setting that did not exist yet. Once a setting is held, repeating the current value changes nothing. The first write is also one-way: you can pick other values later, but `null` is not accepted. These rules govern the marketplace field `default_installation_preference`.